SDK and API names can drift by version, which means that the current names should be checked against the docs before a release goes out. That warning comes from the note at the start of the Zoom plugin's "Video SDK Web 5-Minute Preflight Runbook", part of a Claude plugin for Zoom integrations. The same note explains that the skill is entered through `SKILL.md`, and that the runbook is recommended as an operational convention without being a file that the skill requires.